**Our gateway expects a token that expires quickly, sent as an HTTP header. Does Claude Code have a way to supply that on its model requests?**

Yes. Claude Code 2.1.341 added a setting named `customHeadersHelper` for this case. The setting is for a command, and that command adds HTTP headers to the requests Claude Code makes to the model. Anthropic's changelog describes it as being "for gateways that need a short-lived token", which matches your setup. You need version 2.1.341 or later to use it.